# Letter to a new teammate building a web research agent

You asked whether our Claude research agent should get a second model. Here is what Anthropic measured with Claude Fable 5, alone and as an orchestrator, meaning a lead model that delegates to a worker.

Try the effort setting first. DeepWideSearch poses 220 questions over 15 domains, each mixing many-row collection and multi-hop retrieval. With 3 runs per configuration, Fable 5 at `low` effort did as well as an orchestrator with a Claude Sonnet 5 worker and cost 29% less. It also finished sooner than at its default effort: 4.5 minutes per problem against 7.9.

Hard browsing questions point the same way. On the full BrowseComp benchmark, Fable 5 alone hit the accuracy of the orchestrator configuration tested on that set at 22% to 30% lower cost.

Delegation won on routine work with a long cost tail. Across 10 BrowseComp problems that the model reliably solved, a Fable 5 orchestrator with one Sonnet 5 worker compared like this, per run:

| | Delegated | Fable 5 alone |
| --- | --- | --- |
| Average | $6.45 USD | $11.99 USD |
| 90th percentile | $12 USD | $33 USD |
| Most expensive | $42 USD | $84 USD |

That is about half on average and about a third at the 90th percentile. The $84 USD run also got the answer wrong. Allow a band of about 20% on the delegated column.

The ten were picked from a slice of 26: delegation had to be right in all 5 runs, and Fable 5 alone in both archived runs. Those selection runs are the 50 delegated runs behind the table. Only Fable 5 alone ran again, ending with 68 correct out of 70.